Plumbers and electricians text a quoting agent from job sites, often in bursts: the address, then the fault, then a correction. The developer's SMS bridge replies "Please wait" to anything arriving mid-answer, and the tradespeople find it maddening.

That guard is unnecessary with Claude Managed Agents (beta). The server queues user events and processes them in order, so the bridge can forward each text as a `user.message` without waiting for a response to the previous one.

Two session states still reject it with a 400. One is `stop_reason: requires_action`, when a call is waiting on the client; the other is `budget_reached`, when the session is paused at its spending cap. Both accept only settle events: `user.tool_confirmation`, `user.tool_result`, `user.custom_tool_result` and `user.interrupt`. With async tools, a session waiting on the client usually does accept the `user.message`.